**On Amazon Bedrock, what policy does my MCP toolset end up with if I never specify one?**

It gets `auto`, the policy under which the server decides whether to allow a call, deny it or ask you. Where `auto` isn't available, it gets `always_ask`, so every call waits for your approval. The same rule covers the agent toolset: either kind of toolset, sent on Bedrock with no permission policy, is treated this way.

That is Bedrock's own behavior. The general API defaults in Claude Managed Agents are `always_allow` for the agent toolset and `always_ask` for MCP toolsets. Amazon Bedrock offers Managed Agents permission policies in beta for all models.